`firm-reminder.md` is a reference example in the invoice-chase skill of Anthropic's Small Business plugin, kept in the anthropics/knowledge-work-plugins repository on GitHub. It shows a payment reminder email addressed to a made-up customer, Smith LLC, whose USD 450 invoice is 47 days past due and who paid late on 3 of its last 4 invoices. The example gives this customer the score `repeat-late` and writes the email in a Firm tone.